**Incident review: a research agent returned refusals despite client-side fallback**

*Background.* This illustrative incident involves a Java service that runs an agent on the Claude API with `claude-sonnet-5-5` as its first model. The service installed the client-side fallback middleware, which exists to retry a declined request on another model. Users nonetheless saw responses with `stop_reason` set to `refusal`.

*Investigation.* The team worked from the likely causes for this symptom, ranked from most to least common:

1. All the models declined.
2. The category is one that server-side fallback excludes.
3. Default routing has no model for the category.
4. The fallback model was unable to run.
5. The request never went through fallback.

Nothing had been logged about refusals, so the team began recording two values for each: the category and `model`. In Java the category is `stopDetails.category`, the same spelling PHP uses. C# and Go write `StopDetails.Category`, and the API field is `stop_details.category`.

*Findings.* One group of refusals named the final fallback model in `model`. That is cause 1: when every model declines, the caller receives the last model's refusal, and `model` identifies that last model. The other group came from cause 5. A subagent sent its own requests without fallback, and a background worker called methods outside the beta Messages methods. The middleware handles calls to the beta Messages methods only, so those calls were never retried. Retry handlers are a third known route around fallback, so the team audited those as well.

*Actions.* The subagent and worker now send requests through the middleware using the beta Messages methods. For refusals that still arrive, the service identifies the cause from the response and retries on another model itself, provided the category allows a retry.